**Q: I'm the front-end person on our team. We're getting citation data back from Claude, but what's a good way to present it without cluttering the answer?**

Numbered references work well. With Claude's citations feature, which reports where in your provided documents Claude found its information, you can place citation numbers in the response text and link each one to the detailed citation information. When a user hovers over or clicks a number, your interface shows exactly which document and which pages Claude referenced. For a PDF, the citation supplies what you need for that display: `document_title`, `start_page_number`, `end_page_number` and the quoted `cited_text`. Users can then verify the information themselves, which builds their confidence in Claude's responses.